An analyst's market research tool sends several helpers off at once, each starting from a clean slate, and a separate helper double-checks the final report. A colleague says everything should be collapsed into one agent. The analyst is not convinced.

The README of the single agent loop kit (GitHub repository anthropics/single-agent-loop-kit) supports his doubt. It names three good reasons to keep a subagent: parallel research across fresh contexts, independent verification, or work that reads far more than the main agent needs afterwards. Subagents like these earn their context, and a system made of them is one of the cases in which the kit is not needed. If he runs the kit's audit, which gives each subagent a verdict of fold, merge, call as a tool, or keep, the README says the audit will tell him so.